Olu runs the help desk at an architecture firm and is updating the staff FAQ. He has written that every file ever added to a Claude chat in Excel disappears after four weeks, and a colleague asks whether that covers a drawing schedule she attached in June 2026.

It does not. The Claude for M365 add-in started setting an expiry on attached files on September 15, 2026. Earlier versions of the add-in set no expiry on the files that they uploaded to Anthropic, so her June upload was given none, and the add-in does not delete files itself.

Olu's entry needs the conditions. With a Claude account sign-in, a file that the add-in uploads with an expiry expires 28 days after the upload. If Anthropic does not accept an expiry for the user's organization, the add-in uploads the file with no expiry.